`client.Messages.Create` sends a request to the Claude API from the Anthropic C# SDK. It is awaited, and it takes a `MessageCreateParams` object that sets `Model`, `MaxTokens` and `Messages`. The client is made with `AnthropicClient client = new();`, and the file imports the `Anthropic` and `Anthropic.Models.Messages` namespaces. A user turn in `Messages` is a `UserMessageParam`.

```csharp
using Anthropic;
using Anthropic.Models.Messages;

AnthropicClient client = new();

var response = await client.Messages.Create(new MessageCreateParams
{
    Model = "claude-opus-5-6",
    MaxTokens = 1024,
    Messages = [new UserMessageParam { Content = "Review process() in utils.py." }],
});
```